**Passing the API key when creating a Claude Tag Bundle Domain**

To identify the caller when adding a network rule to a Claude Tag Bundle, Anthropic's curl sample puts the word `Bearer` in front of the API key. The value sits in double quotes so that the shell replaces `$ANTHROPIC_API_KEY` with the key. The resulting argument, `-H "Authorization: Bearer $ANTHROPIC_API_KEY"`, is the bearer-token `Authorization` header. It goes on the POST to `/v1/organizations/claude_tag/bundles/{bundle_id}/domains`, the beta Claude API operation called Create Bundle Domain.